**Converting MCP tools, prompts and resources in Python**

Developers who have tools, prompts, or resources from MCP (the Model Context Protocol) and want to convert them for use with Anthropic's Python SDK can turn to helpers built into the library. Those MCP conversion helpers arrived on 2026-02-25, when release 0.84.0 came out. All three object types were covered in that single release, so 0.84.0 is the number to check for.